**Is there a webhooks-specific beta flag?**

*I've been hunting for a header value with "webhooks" in its name and can't find one. What am I missing?*

You won't need one with that word in it. Webhooks for Claude Managed Agents, which notify your endpoint of major state changes so that you don't have to poll, have a single required beta header, and it is named for the product:

```
managed-agents-2026-04-01
```

Copy the value exactly, including the date. A beta header opens access to experimental features before they join the standard API, and it applies here because Managed Agents webhooks are in beta on all models, on the Claude API and on Claude Platform on AWS.